**Tunnel client limit for an MCP tunnel (Claude Enterprise)**

The tunnel client limit caps one Claude Enterprise MCP tunnel at three tunnel clients across all of its installs, where an install is a copy of the tunnel stack on a cluster or host. Clients are counted one for each Helm pod or Docker Compose host. An added Docker Compose host therefore contributes one tunnel client to the total.